**Q: I've been citing SEP-1686 as the only MCP proposal on tasks. Am I missing anything?**

You are missing a later one. Tasks in the Model Context Protocol (MCP) are the subject of two Specification Enhancement Proposals (SEPs), the documents through which major MCP changes are proposed. SEP-1686, titled "Tasks", is a Standards Track proposal created on 2025-10-20. SEP-2663, titled "Tasks Extension", came about six months afterward, on 2026-04-27, and its type is Extensions Track.

Each of the two has status Final. Because the titles are so close, give the number when you refer to either one. You can read them on the MCP docs site at `/seps/1686` and `/seps/2663`.